**Enabling tools on purpose, one at a time**

An agent that drafts replies from help center articles has little use for tools that run commands or write files. Anthropic's advice for Claude Managed Agents (beta) is to switch tools off by default and then turn on only what the job requires, which here might be `web_fetch`. The switch is on the agent toolset: assign `false` to `default_config.enabled`, which Java and PHP call `defaultConfig.enabled` and C# and Go call `DefaultConfig.Enabled`.